Priya, a platform engineer, is scripting the install of a Claude Code plugin that comes with its own MCP server. She wants to pass a setting to that server, and the bare setting name is rejected.

When a plugin ships an MCPB bundle file that declares `user_config` of its own, the bundled server's keys are written `<server>.<key>` in the `--config` flag of `claude plugin install`. Setting such keys requires Claude Code v2.1.285 or later. For this kind of plugin, an undeclared key produces a message reading `isn't declared in this plugin's userConfig or by its bundled MCP servers.`, and the known keys it lists include the server's keys.

One case differs. If the manifest references the bundle by URL, Claude Code doesn't read it at install time. Its keys aren't listed, and the message tells Priya to configure it in `/plugin`.